`fallbackModel` in TypeScript and `fallback_model` in Python, the Claude Agent SDK options for backup models, accept either one model or a comma-separated list of backups. The chain of backups has a cap. This TypeScript example lists two:

```typescript
const options = {
  model: "claude-fable-5",
  fallbackModel: "claude-opus-5,claude-sonnet-5",
};
```

A single backup in Python looks like `fallback_model="claude-opus-5"` with `model="claude-fable-5"`. In TypeScript, setting the fallback equal to `model` throws an error at startup.